Dr. Okafor leads a genomics group and has three worries about letting his team use AI. He wants help with data the team treats as sensitive without handing that data over, he distrusts answers he cannot trace, and he would like to delegate whole routines without guessing whether the output is sound.

The Claude Academy course AI Fluency for Scientists (beta) sets out to teach exactly these three skills. By the end, learners can get help analyzing sensitive data without sharing the data itself. They learn to request answers they can check, with the code, the assumptions and the sources laid out. They also learn to hand off an entire workflow and then test whether the result deserves trust. Dr. Okafor can point his team to the course as training that addresses each of his concerns.